After months of connecting Ory Network to a tool his nonprofit relies on, a volunteer programmer thinks other Ory users could benefit from the same work. He wants to share it with Ory's wider community rather than keep it in his organization's private code. The Ory Agent Plugin for Claude Code has a skill aimed at this goal, `ory-contribute-integration`. Per the plugin's marketplace listing, it authors a new Ory Network integration as a contribution to the public ory/integrates repository, and it is meant for users who want to contribute an integration back to Ory. The deciding factor is where the result ends up. Work destined for the public ory/integrates repository belongs to `ory-contribute-integration`, while an integration wired into one's own application is the job of the plugin's `ory-build-integration` skill.